**Usage credits in the Claude mobile apps**

The Claude mobile apps let people who bought a paid plan through the App Store or Play Store purchase usage credits and set a spend limit, in places where in-app purchases are available. Usage credits are the pay-as-you-go balance for working beyond a Pro, Max, or Ultra plan's included limits. Auto-reload, which buys more credits automatically when the balance drops below a threshold, is available only on the web.